**When does the key from the Helm charts run out?**

An operator who inherits a self-hosted Claude Managed Agents cluster may not know how old its environment key is. For the key that the `cma-server` and `cma-sandboxes` Helm install created, Kubernetes itself has the answer: describe the Secret named `cma-environment` in the namespace `cma`, and the expiry is visible there. If that date is 60 days away or less, the key is in its renewal window.

```bash
kubectl -n cma describe secret cma-environment
```